Rafael's IDE plugin connects to Model Context Protocol (MCP) servers run by many different companies. He can't tell in advance which of their sign-in services protect authorization codes, so his workaround is to start the flow anyway and see what happens.

The protection in question is PKCE, where the client creates a secret verifier-challenge pair so that only it can redeem the code. OAuth 2.1 and PKCE define no mechanism for discovering support, so the MCP authorization specification (version 2026-07-28) says clients MUST rely on authorization server metadata to verify it.

With OAuth 2.0 Authorization Server Metadata, the field to look for is `code_challenge_methods_supported`. When it is absent, the authorization server does not support PKCE, and the MCP client MUST refuse to proceed. Rafael replaces his try-and-see logic with a metadata check that halts authorization whenever the field is missing.